An overnight code-migration bot stalls whenever one of its agents wants to do something that needs a go-ahead, and the developer is tempted to approve everything so the job moves. The bot follows dynamic workflow runs (jobs the agent starts for work with many pieces) in Claude Managed Agents (beta), and its loop answers only custom tool calls whose `evaluated_permission` is `allow`. Calls that pause for confirmation, under `always_ask` or under `auto` with no determination, get no reply from such a loop and wait indefinitely.

The fix is a branch that answers each `agent.tool_use`, `agent.mcp_tool_use` or `agent.custom_tool_use` event whose `evaluated_permission` is `ask`. With nobody watching overnight, the bot is unattended, so that branch should deny. Approving every call is the wrong repair, because it would turn `always_ask` into always allow.